**Is `helm uninstall` alone the way to take down one MCP tunnel install?**

Two steps precede it. To stop a departing Helm install of a Claude Enterprise MCP tunnel stack, scale the deployment to zero, wait for the gateway pods to be deleted, and then uninstall:

```bash
kubectl -n mcp-tunnel scale deployment/mcp-tunnel --replicas=0
kubectl -n mcp-tunnel wait --for=delete pod --timeout=330s \
  -l app.kubernetes.io/instance=mcp-tunnel,app.kubernetes.io/component=gateway &&
  helm uninstall mcp-tunnel -n mcp-tunnel
```

The `&&` lets the uninstall run only after the wait succeeds. Should the 330-second wait time out, look for a stuck pod with `kubectl -n mcp-tunnel get pods` before you rerun the commands. Use the departing install's own cluster context, and its own name if that isn't `mcp-tunnel`.